`web-shared/` is the npm package that all eight web apps import in the examples of Anthropic's anthropics/commerce-agents repository. It contains the API client, the session and turn hooks, the event types, the transcript and inspector components, shared primitives and icons, and two app frames, `storefront/` and `portal/`. Its `protocol.ts` mirrors `commerce_common/streaming.py`. The workspace in `examples/package.json` covers `web-shared` along with every `*/storefront-web` and `*/merchant-web`, and one command installs them all:

```bash
(cd examples && npm ci)
```